New risks introduced by a protocol amendment trigger re-consent in a clinical trial: the institutional review board (IRB) receives the amended informed consent form, and it is signed by people already enrolled as well as by newcomers. For documentation of consent generally, signatures and dates come from the person obtaining consent and from the participant or the participant's LAR (legally authorized representative). Study records hold the original, a copy goes to the participant, and the medical record notes the consent. The clinical-trial-protocol skill in Anthropic's anthropics/healthcare GitHub repository states these rules in subsection 10.1.